**Cross-region inference profile prefixes in Claude Code**

Cross-region inference profile IDs are what Claude Code resolves its built-in default models to on the Amazon Bedrock Invoke API. Each ID begins with a prefix, as in `us.anthropic.claude-opus-5-6`, and Claude Code prefers one according to the resolved AWS region:

| AWS region | Prefix |
| :- | :- |
| `us-gov-*` (AWS GovCloud) | `us-gov.` |
| `us-*` | `us.` |
| `eu-*` | `eu.` |
| `ap-*` | `apac.` |
| All other regions | `global.` |

The region-derived prefix is a preference, so Claude Code doesn't guarantee that the resolved profile carries it.